The analyzing-financial-statements skill, a custom skill for Claude in Anthropic's claude-cookbooks repository, has two scripts. `calculate_ratios.py` is the main calculation engine for all financial ratios. `interpret_ratios.py` provides interpretation and benchmarking. The skill's SKILL.md lists both under its "Scripts" heading, and together they match the skill's stated capability of calculating and interpreting financial ratios.